**Vision in the Messages API**

Vision is Claude's ability to read images as well as text in a Messages API request, for example with Claude Opus 5.6 (`claude-opus-5-6`). An image can use either of the source types `base64` and `url`. The supported media types are `image/jpeg`, `image/png`, `image/gif`, and `image/webp`. An `image` block goes in a `user` message's `content` array, where it can sit next to a `text` block.